A research lab keeps its collection of Claude plugins in a private GitLab repository. Its programmers added that collection in Claude Code without trouble, but a lab coordinator couldn't add it for herself on claude.ai.

Such a collection is a plugin marketplace, and the accepted hosts differ by surface. For a marketplace you add yourself in chat and Cowork, the hosts are GitHub and GitHub Enterprise repositories, and public GitLab and Bitbucket repositories. A private GitLab repository isn't among them. Claude Code is broader: it accepts any Git repository, GitHub shorthand, URL, or local path.

For the coordinator to add the marketplace herself, the lab needs it on GitHub, on GitHub Enterprise, or in a public GitLab or Bitbucket repository. Repositories that an organization syncs to distribute plugins follow different rules.